**Q: We manage Microsoft Edge by policy, and plugin MCP server sign-ins in Claude Desktop on 3P keep timing out. Which Edge policies matter?**

Two policies are worth checking. Signing in to a plugin's remote MCP server in Claude Desktop on 3P (third-party) times out if the `claude://` link doesn't reach the app within five minutes. In Edge:

- A `URLBlocklist` entry such as `claude://*` blocks the link, so look for one first.
- An `AutoLaunchProtocolsFromOrigins` entry with the protocol `claude` and the authorization server's origin opens the link without asking the user.

The second policy matters because a sign-in can also time out when the user doesn't let the browser open Claude Desktop.